**Can I just hand Claude a link to a chart?**

*Our dashboards export charts to web addresses. I was told the Claude API needs the actual image bytes in the request. True?*

Not when the image is hosted online. A URL source is a reference to that hosted image, so the request doesn't embed its bytes. In the Python SDK, with `image_url` holding your chart's address:

```python
client = anthropic.Anthropic()
message = client.messages.create(
    model="claude-opus-5-6",
    max_tokens=1024,
    messages=[
        {
            "role": "user",
            "content": [
                {"type": "image", "source": {"type": "url", "url": image_url}},
                {"type": "text", "text": "Describe this image."},
            ],
        }
    ],
)
```

The advice you heard does hold on two platforms. Amazon Bedrock and Claude Models on Google Cloud (Google managed) have no URL sources, so there you embed the chart as base64.